**Testing a Zoom Team Chat webhook endpoint**

Checking a webhook endpoint requires a POST request, because webhooks accept only POST. The Zoom plugin's Team Chat troubleshooting guide, in Anthropic's knowledge-work-plugins repository, does this with curl and a small JSON payload:

```bash
WEBHOOK_BASE_URL="http://YOUR_DEV_HOST:4000"

# Use POST instead
curl -X POST "$WEBHOOK_BASE_URL/webhook" \
  -H "Content-Type: application/json" \
  -d '{"event":"test"}'
```

Opening the same URL in a browser sends a GET request instead. The browser then displays "Cannot GET /webhook", which the guide labels as expected behavior rather than a fault.